An uploaded `data.csv` appears next to the agent's results when the files of a Claude Managed Agents (beta) session are listed, because the session-scoped listing covers mounted inputs as well as outputs. Download code needs a test that passes over those inputs before it calls `client.beta.files.download(f.id)`. The test reads the entry's `downloadable` field, as in this TypeScript loop:

```ts
const files = client.beta.files.list({
  scope_id: session.id,
  betas: ["managed-agents-2026-04-01"],
});
for await (const f of files) {
  if (!f.downloadable) continue; // skips data.csv and other mounted files
  const resp = await client.beta.files.download(f.id);
  console.log(await resp.text());
}
```